**Q: If I only have time to add one safeguard against prompt injection to my Claude computer use agent, which one?**

Add human-in-the-loop confirmation for high-stakes actions. Anthropic's May 2026 article "Best practices for computer and browser use with Claude" calls it the single most effective mitigation against prompt injection, regardless of how well classifiers perform. In practice, the agent pauses and asks the user to confirm before it performs an irreversible action, such as submitting a form, making a purchase, sending a message or modifying data. Anthropic recommends this for any computer use deployment, because the classifiers that scan for injected instructions are, in its words, "one layer of defense, not a complete solution."